A pull request for a podcast show-notes generator contains the line `output_config={"effort": "adaptive"}`. Its author wanted Claude Sonnet 5.5 to judge for itself how much reasoning each episode deserves. The reviewer should reject that value. In the Claude Messages API, `adaptive` names a thinking mode, in which Claude determines when and how much to think. It is not an effort level and must not be passed as one. Effort takes a level: Claude Sonnet 5.5 supports `low`, `medium`, `high`, `xhigh` and `max`. Adaptive thinking is already that model's default, so the corrected call in the Python SDK only picks a real level:

```python
client = anthropic.Anthropic()

response = client.messages.create(
    model="claude-sonnet-5-5",
    max_tokens=4096,
    messages=[{"role": "user", "content": "Draft show notes for an episode on urban beekeeping"}],
    output_config={"effort": "medium"},
)
```